Before moving a Claude Code login back into the macOS Keychain, find out whether the Keychain accepts writes. The sign of trouble is a warning beginning `macOS Keychain is not writable`. Read the fix attached to it: the wording `Unlocking the Keychain won't help` means you follow that fix rather than unlocking, and if the shell is sandboxed you begin the procedure again outside the sandbox. The report comes from running `claude doctor` in the same shell where you start Claude Code.